Giving a Claude Opus 5.6 deployment in Microsoft Foundry a custom name such as `support-bot` changes what requests must send: `model` (spelled `Model` in the C# and Go SDKs) has to be `support-bot`, since `claude-opus-5-6` is only the default name. A name mismatch is one thing to rule out, alongside a model that was never deployed and a model or deployment unavailable in your Azure region, when Foundry answers `Model not found` or `Deployment not found`.